If a decoded Microsoft Entra token reports version `1.0`, its `iss` claim reads `https://sts.windows.net/<TENANT_ID>/`, and Anthropic needs that precise string as the federation issuer's URL before it will exchange the token for Claude API access. While setting up Workload Identity Federation in the Claude Console, open the **Connect workload** wizard and find the **Token issuer** selector. Skip **v2.0 (login.microsoftonline.com)**, which is for v2.0 tokens, and choose **v1 (sts.windows.net)**.